**Looking up people, permissions, and the current user**

To find a colleague's contact details by name or email address, Claude needs the `People.Read` scope on Claude Desktop's local Microsoft 365 connector, and it then calls `search_people`. Checking which scopes Microsoft Entra actually grants the connector for the signed-in user is done with `get_granted_scopes`. The profile of the person who is signed in comes back from a third tool, `get_me`.